The permission slip that a youth football coach needs to complete is a flat PDF: clicking on its blanks does nothing. For a PDF without fillable form fields, the FORMS.md file in the research-agent demo's pdf skill (anthropics/claude-agent-sdk-demos) has Claude visually determine where the data should go and add it as text annotations. It lists four steps, to be followed exactly, and says all of them must be performed so that the form is accurately completed. First, Claude converts the PDF to PNG images and determines field bounding boxes, the rectangles that mark labels and entry areas. Second, it creates a JSON file with the field information, along with validation images showing the boxes. Third, it validates the bounding boxes. Fourth, it uses them to fill in the form.